Keeping a note that only its author can see is possible in KoalaFix, the Claude marketplace connector for shared team memory, and the tool for it is `save`. One limit applies to that privacy, since a full export of the organisation includes the note. When the author later asks for a private note to be copied to the team, KoalaFix uses a second tool, `share`.